Marcus maintains the offboarding script for a tutoring service that calls the Claude API. His draft removes a departing student's user profile as step one, while a background worker may still be attaching that student's profile ID to requests for a few more minutes.

He has the steps backwards. The Claude API's Delete User Profile endpoint, `DELETE /v1/user_profiles/{user_profile_id}` (documented under beta), comes with one instruction about sequence: stop sending the profile's ID first. Marcus should reorder the script so that it shuts off every place that passes the student's `uprof_...` ID, including the background worker, and sends the DELETE request only after that.

If he wants to know what happens to a profile once it has been deleted, Anthropic's User profiles guide is where that behavior is described.